**Q: Minimal Python subagent for the Claude API?**

Filter the tools to those named, seed `messages` with the task, and loop. Each turn appends the assistant content, then either returns the text (no `tool_use` blocks) or sends `tool_result` blocks with matching `tool_use_id`. The loop stops at `max_turns`. This version is trimmed from the Claude Cookbook. `HAIKU` is your Haiku model string, `TOOLS` and `PRECEDENTS` are tool definitions, and `exec_plus` runs a tool.

```python
client = anthropic.Anthropic()

def subagent(task, tool_names, *, model=HAIKU, max_turns=3):
    sub_tools = [t for t in TOOLS + [PRECEDENTS] if t["name"] in tool_names]
    messages = [{"role": "user", "content": task}]
    for turn in range(1, max_turns + 1):
        r = client.messages.create(
            model=model,
            max_tokens=512,
            system="You are a claims sub-adjuster. Use the tools to gather what "
            "you need, then answer the task in one terse line.",
            tools=sub_tools,
            messages=messages,
        )
        messages.append({"role": "assistant", "content": r.content})
        calls = [b for b in r.content if b.type == "tool_use"]
        if not calls:
            text = next((b.text for b in r.content if b.type == "text"), "")
            return text.strip()
        messages.append({
            "role": "user",
            "content": [
                {
                    "type": "tool_result",
                    "tool_use_id": tu.id,
                    "content": exec_plus(tu.name, tu.input),
                }
                for tu in calls
            ],
        })
    return "(max_turns)"
```